# Questions and Answers: What Vibecode Users Build, and What Comes Next

Vibecode is a phone-based app builder powered by Claude. These answers draw on Anthropic's case study of the company.

**What have users made so far?**
Categories include retail platforms, health and fitness trackers, internal business tools, wellness apps, and AI-powered applications. Two specific examples are an Australian land-sales marketplace with listings and full transaction capabilities, and a virtual sensory board designed for children with autism or sensory processing needs.

**What is an agentic app?**
It is an application with AI capabilities built directly into it. Vibecode is enabling users to create these with the Claude Agent SDK. CEO Ansh Nanda said: "We don't want people to just be able to build apps with AI. We want people to push the edges of possibility and actually create agentic apps. We believe vibe coders will be pushing the boundary with what is possible, not just creating simple applications."

**What does Claude Managed Agents change?**
In Nanda's account, the earlier approach was manual: users would run LLMs in sandboxes, manage their lifecycle, supply appropriate tools, and supervise execution, and setting this up could take weeks or months. With Claude Managed Agents, he said, a few lines of code produce the same infrastructure at least 10x quicker. He expects developers and vibe coders alike to build a new wave of AI-native applications as a result.

**How will Vibecode handle future models?**
The company plans to integrate new Anthropic models immediately as they are released. It expects to keep Claude at the core of its product, using it to create customized subagents and skills.